A sales team lead had a rough week: a customer backed out at the last minute, and two open positions are still unfilled. She is unsure whether either belongs in her weekly note to leadership, since neither is a technical fault.

Both belong, under the 3P format ("Progress, Plans, Problems") that the internal-comms skill in Anthropic's anthropics/skills repository describes for Claude. The Problems section covers anything that is slowing the team down. The guide's own examples include too few people, bugs or blockers that prevent the team from moving forward, and a deal that fell through. The test is whether something holds the team back, so the category is wider than software defects. The lost customer matches the guide's example of a deal falling through, and the empty seats match its example of having too few people.